**We run our own Firecrawl instance. Can the Claude Code plugin talk to it?**

Yes. The Firecrawl plugin for Claude Code supports self-hosted Firecrawl instances, meaning deployments that you run yourself. The connection is made through custom API endpoint configuration: you configure the plugin with the API endpoint of your own instance. The plugin itself is the same one in the Claude plugin marketplace that integrates Firecrawl's scraping, crawling and search capabilities into Claude Code, with commands such as `/firecrawl:scrape` and `/firecrawl:crawl`.